A partner may be unsure whether the way its product references Claude meets the branding rules for Claude Managed Agents, which is in beta. The lists of allowed and disallowed names settle cases such as dropdown labels. For any remaining doubt about compliance, the place to ask is https://www.anthropic.com/contact-sales, the contact page of Anthropic's sales team.